**Typed stock-trade data from an image with LlamaIndex and Anthropic**

Fund ARKK, direction Buy, ticker TSLA: these values were extracted from a picture in the Claude Cookbook LlamaIndex multi-modal notebook, published March 8, 2024. The numeric fields came back typed as well, with `shares_traded` as an integer (93664) and `percent_of_total_etf` as a float (0.2453), matching the Python Pydantic model below. The extraction paired `AnthropicMultiModal`, LlamaIndex's Anthropic image-capable LLM class, with `MultiModalLLMCompletionProgram`, and the input was the sample file `ark_email_sample.png`.

```python
class TickerInfo(BaseModel):
    """List of ticker info."""
    direction: str
    ticker: str
    company: str
    shares_traded: int
    percent_of_total_etf: float
```